**Q: Zoom Contact Center asset library: what can the API do?**

A: The Asset Library tag has 12 operations in the Zoom plugin's inventory of the Zoom Contact Center API. They manage two resources: assets under `/contact_center/asset_library/assets` and asset categories under `/contact_center/asset_library/categories`. Each resource supports list, create, get, update and delete, and updates use PATCH. Listing is a GET and creating is a POST on the collection path, while the other three act on a path ending in `{assetId}` or `{categoryId}`. That accounts for 10 operations, and the remaining two duplicate an asset and delete an asset's items. The two updates look like this:

```
PATCH /contact_center/asset_library/assets/{assetId}         updateAnAsset
PATCH /contact_center/asset_library/categories/{categoryId}  updateAnAssetCategory
```